The `preview` field of an `AskUserQuestion` option in the Claude Agent SDK (TypeScript) holds a styled `<div>` fragment generated by Claude. `AskUserQuestion` is the tool for Claude's clarifying questions, and the field appears only when HTML previews are enabled:

```ts
toolConfig: { askUserQuestion: { previewFormat: "html" } }
```

Before the application's callback receives the fragment, the SDK strips out `<script>` and `<style>` tags.